**Q: I've shipped a few OAuth clients before. Can I treat 90 days as the fixed lifetime of a Zoom refresh token and hard-code it?**

That would be a mistake. The oauth skill of the partner-built Zoom plugin, in Anthropic's knowledge-work-plugins repository, says the lifetime of a Zoom OAuth refresh token varies by flow, account and app configuration. About 90 days is common for some user-based flows, but the skill tells you to treat that as changeable behavior.

As for what the token does, the skill describes it as the way to obtain new access tokens without the user re-authorizing. Since access tokens last 1 hour, the refresh token is what keeps a user-based integration working past that hour.